**`enum` in a tool's input schema**

`enum` is the JSON Schema keyword that the Claude Cookbook's "Tool search with embeddings" recipe (Python) uses for a tool parameter with a fixed set of values. It sits beside `type` and `description` in the parameter's definition and lists the permitted values. The optional `frequency` parameter of `calculate_compound_interest`, a finance tool in the recipe's demo library, lists four of them:

```python
"frequency": {
    "type": "string",
    "enum": ["daily", "monthly", "quarterly", "annually"],
    "description": "Compounding frequency",
},
```